**Q: Model ID format for Claude Models on Google Cloud (Anthropic managed)? I assumed Google needs an `@` and a date on the end.**

That assumption is wrong for this platform. Claude Models on Google Cloud (Anthropic managed) is the Anthropic-operated Claude API reached through a Google Cloud project, and it takes the Claude API's own model IDs unchanged. Write `claude-opus-5-6` or `claude-sonnet-5-6` exactly like that. Put no prefix in front of the ID, and use no `@` date separator after it.

If your application already keeps a Claude API model ID such as `claude-sonnet-5-6` in its configuration, that string needs no translation when you point the application at the Anthropic-managed Google Cloud offering.